The Playwright MCP plugin, Microsoft's browser automation server listed in the Claude marketplace, has a set of key capabilities named in its listing. It can navigate to URLs, click elements and fill forms. It handles file uploads and manages browser dialogs. For output, it takes screenshots and generates PDFs. The plugin can also run custom Playwright scripts.